Parents using a Ruby bedtime-story terminal program want to start reading aloud right away, yet nothing appears until Claude has finished the whole tale. The developer considered splitting the story into several small requests to fake progress.

Streaming solves this in a single request. In the Anthropic Ruby SDK, `anthropic.messages.stream(max_tokens:, messages:, model:)` streams the Claude API response using Server-Sent Events (SSE), and it exposes helpers that include accumulation and SDK-specific events. For the story, `stream.text` fits because it yields only the text:

```ruby
anthropic = Anthropic::Client.new
stream = anthropic.messages.stream(
  max_tokens: 1024,
  messages: [{role: "user", content: "Tell a story about a sleepy otter."}],
  model: Anthropic::Model::CLAUDE_OPUS_5_6
)

stream.text.each { |text| print(text) }
```

To look at the streamed items themselves, the developer would iterate with `stream.each { |message| puts(message.type) }` instead, since each item has a `type`.